RailCore, the Indian Railways connector for Claude, checks seats and fares for a travel class. When that class is waitlisted, it shows confirmed options of four kinds: from a nearby halt, on another day, in another class, or on another train. Seat checks pause during the nightly maintenance of IRCTC, where tickets are booked, from about 11:45 PM to 12:20 AM IST.